**LaTeX math rendering in Claude Code for VS Code**

LaTeX math rendering was added to Claude's responses in VS Code by Claude Code 2.1.301 on October 15, 2026. It covered both block and inline notation:

- Blocks: `$$` and multi-line `\[ … \]`
- Inline math: `$…$` and `\(…\)`

The release listed this addition for VS Code specifically.